**Q: What has to be in place before running the translation kickoff prompt in the Claude Code Migration Kit?**

A: The kit's `prompts/04-translation-kickoff.md` lists four prerequisites:

1. An amended `RULEBOOK.md`, the rulebook that every agent reads during translation.
2. A complete inventory.
3. A manifest at `migration/manifest.tsv` that maps each source path to a target path, following the rulebook's naming rules.
4. `templates/settings.json` copied to the target repo's `.claude/settings.json`.

The fourth item has a stated purpose: the copy is there "so the banned commands actually deny." Timing is a separate condition. The prompt belongs to Step 3 of the kit's process and runs after the stress test is signed off.